**Fallbacks when the provider lacks server-side support**

Not every API provider supports server-side fallbacks. For providers without them, the Anthropic C# SDK offers middleware that performs fallbacks on the client. This client-side fallbacks middleware shipped on 2026-06-09 in version 0.5.0 of the Anthropic.Vertex package, the same release that added support for server-side fallbacks on refusal.